**If I link our AWS account to the wrong Anthropic org while setting up Bedrock ZDR, I can just unlink it and redo it, right?**

No. You can't unlink an AWS account yourself, so pick carefully the first time. For zero data retention (ZDR) for end customers on Amazon Bedrock, the right choice is the Anthropic organization on the Claude API that holds your user profiles.

There's one case where that rule doesn't give you an answer. When your user profiles are on Claude Platform on AWS, ask your Anthropic account team how to get ZDR.